# Questions and Answers: The Bun Rewrite and Access to Claude Code Dynamic Workflows

**Who ported Bun, and with what result?**
Jarred Sumner ported Bun from Zig to Rust using dynamic workflows, the Claude Code feature in which Claude orchestrates many parallel subagents. According to Anthropic's May 28, 2026 announcement, the port came to roughly 750,000 lines of Rust, passed 99.8% of the existing test suite, and took eleven days from first commit to merge.

**Was the Rust version in production?**
At the time of the announcement it was not yet in production.

**Did one workflow do everything?**
No, the work ran in stages. One workflow worked out the right Rust lifetime for every struct field in the Zig codebase. The next produced each `.rs` file as a behavior-identical port of the matching `.zig` file, with hundreds of agents in parallel and two reviewers on each file. A fix loop followed, driving the build and test suite until both ran clean. Once the port had landed, an overnight workflow addressed unnecessary data copies and opened a PR for each for final review.

**Where can other developers use the same feature?**
Dynamic workflows are generally available to Pro, Max, Ultra, Team, and Enterprise plans in the Claude Code CLI, Desktop, and the VS Code extension. They are also offered on the Claude API, Amazon Bedrock, Vertex AI, and Microsoft Foundry.

**How is a workflow started?**
There are two routes. A user can ask Claude directly, with a request such as "Create a workflow", or can switch on `ultracode`, a Claude Code setting under which Claude decides when to use a workflow. Anthropic recommends turning on auto mode for the best experience.